**`shutdown_timeout`, and its companion `log_level`**

`shutdown_timeout` tells the MCP tunnel proxy (Claude Platform, research preview) how long to wait for in-flight requests during graceful shutdown; the default is `30s`. `log_level` sets logging verbosity to `debug`, `info`, `warn` or `error`, and the default is `info`. Written out, the defaults are:

```yaml
shutdown_timeout: 30s
log_level: info
```

Both fields can be omitted from the proxy configuration.